**Connected tools and the quality of Claude Tag replies**

Tool connections give Claude Tag access to the places where a team's work lives. When that access is missing, the likely symptom is replies that feel thin or generic. The fix is to ask whoever manages Claude Tag for the channel to connect those tools to the channel. A user's own connectors can also cover that user's requests, provided this option is available to the organization.